A fishing-charter booking assistant sends simple turns from Claude Fable 5.1 to Claude Fable 5. Its developer wants a counter for how often earlier reasoning is left out, and has wired it to the diagnosis header. The counter stays at zero.

Two checks run on a replayed `thinking` block. The model check asks whether the current model reads blocks from the model that produced it. The prefix check asks whether the conversation before the block is unchanged. The diagnosis header belongs to the prefix check, so a downgrade, meaning a switch to a model that cannot read the blocks, does not produce it.

The Claude API reports these drops only when the preserved-thinking beta header is on the request, one entry per block:

```
{"type": "thinking_dropped", "reason": "model_binding_mismatch", "path": ...}
```

The counter should tally those entries. Status codes won't show the drops either, since as of 2026-09-03 the request returns 200.